When a job on another system errors out, Claude needs to learn two things: the tool call is over, and it went wrong. On the Claude Messages API, `is_error: true` on the `tool_result` block conveys both. Async tools (Claude Opus 4.8 and newer models) add an equivalent spelling, `status: "failed"`. Describe the error in non-empty text `content`, and drop `is_error` from the block if you use `status`, whatever value `is_error` had. Batch processing rejects the `status` field on tool results, so this spelling isn't usable there.